**Restart Claude in a Claude Code project**

**Restart Claude** reconnects Claude to a project conversation, the ongoing chat where it coordinates your tasks. It appears as a button on the "Claude's replies aren't getting through" banner. The same action is available under **Project settings > Advanced**, where you click **Restart** in the **Restart Claude** row. A reply that Claude was partway through writing is lost when you restart. Threads, the sessions running individual tasks, are unaffected. Projects are in public beta on Pro, Max, Ultra, Team, and Enterprise plans.